# Code review: a `jj` remap committed to a shared repository

**The change.** A contributor wants teammates who use Claude Code's vim editor mode to leave INSERT mode by typing `jj`, and adds this to the project's `.claude/settings.json`:

```json
{
  "vimInsertModeRemaps": { "jj": "<Esc>" }
}
```

**Comment 1, blocking: wrong file.** Claude Code ignores `vimInsertModeRemaps` entries in a project's `.claude/settings.json`, and also in `.claude/settings.local.json`, so that a checked-out repository can't remap anyone's keystrokes. The setting is read from three places only: the user settings file, the `--settings` flag, and managed settings. Please drop this change. Anyone who wants the mapping can put it in `~/.claude/settings.json`:

```json
{
  "editorMode": "vim",
  "vimInsertModeRemaps": { "jj": "<Esc>" }
}
```

**Comment 2: turning vim mode on.** The `"editorMode": "vim"` line above enables vim-style editing of the prompt. Choosing Editor mode in `/config` is the other way to enable it.

**Comment 3: the entry's shape is correct.** A key has to be exactly two printable characters typed in sequence, which `jj` satisfies. The value `"<Esc>"` is the only supported target, so a follow-up that maps a sequence to some other action won't work.

**Comment 4: explain the timing to teammates.** The first `j` is inserted like any other character. A second `j` within one second removes it and switches to NORMAL mode, with neither letter left in the input. If more than a second passes, or a different key comes next, the characters remain as ordinary text. Someone who needs a literal `jj` can pause between the two presses.